# Three situations side by side: a BAA, Legacy ZDR and Enterprise Frontier Safeguards

This comparison is for companies that have or need a Business Associate Agreement (BAA) with Anthropic and want Enterprise Frontier Safeguards (EFS), in beta on Claude Platform. Two things need a home: EFS and the workloads with protected health information (PHI). The deciding variable is Legacy Zero Data Retention (ZDR). The "no-PHI record" below is the record that Anthropic keeps when you confirm in the Verification Portal that an organization doesn't process PHI.

| | Home for PHI workloads | Home for EFS |
| --- | --- | --- |
| No Legacy ZDR | A separate organization with HIPAA readiness on | An organization where no workspace has PHI |
| Legacy ZDR, BAA coverage doesn't rely on it | A separate organization with HIPAA readiness on | A new organization |
| Legacy ZDR, BAA coverage relies on it | The Legacy ZDR workspace, in an organization without the no-PHI record | A new organization |

To tell the last two rows apart, check what the BAA covers in the HIPAA Implementation Guide at trust.anthropic.com/resources.

Both Legacy ZDR rows share two duties. First, talk to the Anthropic account team about the new organization before accepting the EFS terms. Second, with a BAA in place the current organization might already hold PHI, so it must stay free of the no-PHI record. Don't answer **No** to its PHI question, don't link it from another organization, and don't ask for the record.

One limit reaches beyond the table. HIPAA readiness requires a BAA, and with one, EFS isn't currently available on Amazon Bedrock or Claude Models on Google Cloud (Google managed). Anyone already using EFS there should consult the account team before turning on HIPAA readiness.